**`StreamEvent` and `SDKPartialAssistantMessage`**

`StreamEvent` and `SDKPartialAssistantMessage` are two names for the same role in the Claude Agent SDK: the wrapper object around a raw Claude API streaming event. `StreamEvent` is the Python type and is imported from `claude_agent_sdk.types`. `SDKPartialAssistantMessage` is the TypeScript type and has `type: 'stream_event'`. In both languages the raw event is in the wrapper's `event` field, and the wrappers appear only when partial messages are enabled.

```python
from claude_agent_sdk.types import StreamEvent
```